**Q: Claude Managed Agents has a lot of pieces: vaults, memory stores, schedules and so on. How does launch-your-agent decide which ones to bring up with me?**

The interview guide in Anthropic's launch-your-agent skill gives one principle: "Start from the defaults, build what the job needs." Every build begins from a default starting point, and the interview's job is to find what the founder's v0, the first version, actually requires beyond it. Two failure modes are ruled out. The skill should not ask about every primitive (each configurable building block of Claude Managed Agents), and it should not gatekeep the primitives that the job genuinely needs. A founder therefore hears about the pieces that the job calls for, without walking through the entire inventory.